A solo developer runs a Q&A bot for an embedded programming forum on claude-opus-5-6. She wants declined questions tried on another model, but she has no time to evaluate which model suits which kind of refusal.

Server-side fallback, in beta on the Messages API, can make that choice. With `fallbacks` set to the string `"default"`, the API retries on the model that Anthropic recommends for the refusal's category. A category with no recommended model stays refused, so the bot still needs a message for that outcome. In the Python SDK:

```python
client = anthropic.Anthropic()

response = client.beta.messages.create(
    model="claude-opus-5-6",
    max_tokens=1024,
    fallbacks="default",
    messages=[
        {
            "role": "user",
            "content": "How do I prevent buffer overflows in C?",
        }
    ],
    betas=["server-side-fallback-2026-07-01"],
)
print(response.model)
```

The last line prints the model that answered.